A shutdown script at a solar installer sends one request to disconnect the Amazon S3 bucket behind an internal Claude quoting helper, gets a 400 error, and moves straight on to removing IAM roles.

For Enterprise Frontier Safeguards (EFS, beta) on Claude Platform, deleting a `draining` storage destination through the Admin API takes several calls. The API names this record External Storage. In the Python SDK:

```python
client = anthropic.Anthropic()

deleted = client.beta.organization.external_storage.delete(
    "estrg_01SDCCSbTxrXDpWc1phhtcfK"
)

print(f"id: {deleted.id}")
```

The first call returns a 400 error with `external_storage_in_use`. Get the External Storage next. When `status.removal_started` is `false`, the error's message says what to do. When it's `true`, the removal can't be undone, and the script should resend the delete every few minutes, which can take about 30 minutes. Contact the Anthropic account team if it's still refused after an hour. Anthropic's access comes off only after the delete succeeds.